**Q: We send Claude the same long list of tools on thousands of API requests a day, and the list hardly ever changes. How do we stop paying so much for it?**

Use prompt caching. A tool list that is large but fixed is precisely where it is the right choice on Claude Platform. You cache the definitions one time, and that cached prefix (the unchanging opening portion of the request) can be reused over thousands of requests, which lowers what you pay for those tokens.

The condition is stability: the approach fits when the tool definitions stay the same from one request to the next. Keep in mind that the saving is in cost only. The definitions still take up the same number of tokens in the context window.